Retiring a Claude Managed Agents (beta) environment without interrupting current work means blocking new sessions from it while letting existing ones carry on. Archiving does this and also makes the environment read-only. The step cannot be reversed, so confirm first that no future session will need that environment. The endpoint is:

```
POST /v1/environments/{id}/archive
```